**What the streaming format reveals about a Claude integration on AWS**

An engineer who inherits a codebase that calls Claude through AWS can identify the integration from two clues: the API being called and the way responses are streamed.

If the code invokes `InvokeModel` or `Converse`, it is talking to Amazon Bedrock's `bedrock-runtime` endpoint. Streamed output there arrives in AWS event-stream encoding, not as SSE (server-sent events). The client may be one of Anthropic's SDKs, which support Bedrock, or an AWS SDK used directly. In Python the AWS option is Boto3:

```bash
pip install "boto3>=1.28.59"
```

Boto3 code of this kind has a recognizable feature: each `InvokeModel` request body contains an `anthropic_version` value that a developer wrote in. The latest Anthropic SDK sends API version `2026-10-21` by default, but that default has no effect on requests built with an AWS SDK.

If requests instead go to the path `/anthropic/v1/messages` and stream over SSE, the code is using the Messages API on Bedrock's other endpoint, `bedrock-mantle`. That integration is called Claude in Amazon Bedrock, and it applies to the models available on that endpoint.

A third possibility is told apart by who runs the service and how it is paid for. Claude Platform on AWS is an alternative that Anthropic operates itself. Charges come through AWS Marketplace, and feature access is typically same-day. Teams already on Bedrock have a migration guide they can follow.

| Clue | Integration |
|---|---|
| `InvokeModel` or `Converse`, AWS event-stream encoding | Claude on Amazon Bedrock (`bedrock-runtime`) |
| `/anthropic/v1/messages`, SSE | Claude in Amazon Bedrock (`bedrock-mantle`) |
| Anthropic-operated, AWS Marketplace billing | Claude Platform on AWS |